Hostname-based routing is how an MCP tunnel on Claude Platform (research preview) tells your servers apart. Every Model Context Protocol (MCP) server you expose receives its own hostname under your tunnel domain, in the form `docs.<your-tunnel-domain>`. The proxy, Anthropic's routing component that runs inside your network, looks at the hostname of each incoming request and forwards the request to the matching upstream MCP server, meaning the private server that sits behind the proxy.